**Q: What firewall rules does Anthropic's sandbox runtime actually put on a Windows machine?**

Anthropic Sandbox Runtime (srt), whose Windows support is alpha, installs Windows Filtering Platform (WFP) filters machine-wide at each of `FWPM_LAYER_ALE_AUTH_CONNECT_V4/V6`. There are two filters, optionally three:

- a PERMIT for loopback destinations inside the configured proxy port range, `60080–60089` by default;
- a BLOCK for any connect whose token is the `srt-sandbox` account, which includes an AppContainer process started under that account;
- optionally, a second PERMIT for loopback destinations on every port but one.

The optional PERMIT is absent unless the install was run with `--allow-loopback`. `srt-sandbox` is the dedicated local account that sandboxed commands run as.